# Nearest neighbor search with normalized embeddings

Semantic search converts every document and the query into embeddings, which are vectors of floating point numbers, and then selects the document closest to the query in that vector space. This selection is called a nearest neighbor search. The Claude Cookbooks embeddings guide illustrates it with Voyage AI's `voyage-2` on six sample documents. Given the query "When is Apple's conference call scheduled?", the search returned the sample sentence about Apple's call, which was the most relevant one.

Two details of that example deserve attention.

The first is that the corpus and the query are labeled differently when embedded. The stored texts use `input_type="document"`, and the search string uses `input_type="query"`. In the code below, `documents` is the list of six texts and `query` is the question:

```python
import voyageai

vo = voyageai.Client()
doc_embds = vo.embed(documents, model="voyage-2", input_type="document").embeddings
query_embd = vo.embed([query], model="voyage-2", input_type="query").embeddings[0]
```

The second is the similarity measure. Cosine similarity is a popular way to judge how related two embeddings are. Voyage normalizes its embeddings to length 1, and for such vectors the dot product and cosine similarity are the same. One NumPy call therefore scores all six documents, and `np.argmax` returns the position of the highest score:

```python
import numpy as np

similarities = np.dot(doc_embds, query_embd)
retrieved_id = np.argmax(similarities)
```